Stock lookups started vanishing from a camping-gear rental chat right after its developer added a reminder about return dates. The loop adds one user message following each availability check, and the outgoing request now contains neither Claude's tool call nor the stock result.

This is how the Claude SDK tool runner (beta) behaves once your code takes over message history, meaning it modifies the runner's messages inside the loop. For that iteration the runner appends nothing: not the assistant message, not the tool results. A valid conversation is now your responsibility. If the turn should count, supply both pieces yourself. In Python, on a turn whose stop reason is `tool_use`:

```python
tool_response = runner.generate_tool_call_response()
if tool_response is not None:
    runner.append_messages(
        message,
        tool_response,
        {"role": "user", "content": "Mention the return date."},
    )
```

Omitting them makes sense only when you mean to discard the turn and resend it.